**Embedding dimensions and what they mean**

An embedding dimension is one number in a text embedding, the list of numbers that represents a text's meaning. Each one is essentially a score for some quality of the input text, but nobody knows precisely what each number represents. The embedding model learns the meaning of each dimension during training, and humans cannot interpret it directly. When using embeddings in a RAG (retrieval-augmented generation) pipeline with the Claude API, treat labels such as "how happy the text is" as conceptual examples only.